**`show_full_output` in the Claude Code Base Action**

`show_full_output` is an optional input of the Claude Code Base Action (`anthropics/claude-code-base-action@beta`) that shows the full JSON output of a Claude Code run. It carries a security warning: the full output may expose secrets. Its default value is `'false'`, but that default has an exception, since the option is automatically enabled whenever GitHub Actions debug mode is active. The action's security documentation covers the related considerations.